Access to academic publications in Anthropic's Bio-Research plugin is provided by an included MCP server, Wiley Scholar Gateway, while Elsevier and Springer Nature are listed as alternatives rather than included servers. This grouping is the Journal access connector category, and the plugin's files in the anthropics/knowledge-work-plugins repository point to it with the placeholder `~~journal access`.